One cluster at a board-game publisher hosts a rules-lookup bot next to build jobs and dashboards, all with Idira identities. Only the bot should be able to use Claude.

A federation rule in Workload Identity Federation draws that line. For a single Idira Secure Workload Access (SWA) workload, put its complete SPIFFE ID (the identity SWA assigns) in `match.subject_prefix`, and set `match.audience` to `https://api.anthropic.com`:

```json
{
  "name": "swa-prod-my-service-account",
  "issuer_id": "fdis_...",
  "match": {
    "subject_prefix": "spiffe://prod.example.com/k8s-nodegroup/ns/my-namespace/sa/my-service-account",
    "audience": "https://api.anthropic.com"
  },
  "target": {
    "type": "service_account",
    "service_account_id": "svac_..."
  },
  "workspace_id": "wrkspc_...",
  "oauth_scope": "workspace:developer",
  "token_lifetime_seconds": 600
}
```

Here `issuer_id` refers to the federation issuer registered for the SWA trust domain, and `target` names the Anthropic service account the bot acts as. Enter these values in the Claude Console wizard or send them to the Admin API.